Every few weeks, the maintainer of an open-source terminal chat client copies token limits off a web page into the source code, and users file bugs whenever the numbers go stale. Claude Platform exposes this information programmatically through the Models API, so the client can read it at startup instead.

The call is the List Models endpoint, `models/list`. Each available model in the response comes with four useful fields:

- `max_input_tokens` and `max_tokens`, the model's token limits
- `line`, the model line it belongs to, such as `opus`, or `null` when it belongs to none
- `capabilities`, an object that reports supported features, including thinking settings, server tools and async tools

With these values, the chat client can size its conversation history and its requested reply length for whichever Claude model the user selects, with no copied constants.